What `last_sync_read_sha` records is narrow: the commit that a plugin marketplace's last synchronization read from its repository. In the Claude Enterprise Plugins API this is not necessarily the commit that the served versions came from, a served version being the plugin version that members get. The field is therefore not a reliable identifier of the code members are using. On a marketplace that is not synchronized, `last_sync_read_sha` is `null`.